**I was told donor names can never go into an AI tool. Is that true for our nonprofit's Claude account?**

Not in the example policy from Claude Academy's nonprofit tutorial. Its encouraged list for the organization's Claude account includes donor and supporter information: names, contact details and giving history. It also includes program and client data in aggregate or with identifiers removed, and internal operations such as budgets, spreadsheets, process documentation, planning and translating materials.

Two standing rules apply to all of it. A person reviews anything before it leaves the organization, and staff omit names and identifiers when the task doesn't call for them. Bulk donor exports, wealth screening and major-gift research on named individuals are handled more carefully, as ask-first items. Your organization remains responsible for the laws that apply to its data.